Yuki works in a light terminal by day and a dark one at night, and each switch means changing Claude Code's colors by hand. She has also collected many skills and wonders which are the largest.

Claude Code 2.1.111, released April 16, 2026, covered both. It added a theme option called "Auto (match terminal)", which matched the terminal's dark or light mode. Yuki could select it from the theme menu:

```
/theme
```

For her second question, the release gave the `/skills` menu a way to sort by estimated token count. Pressing `t` inside the menu toggled that sorting, so she could compare her skills by size. The figure used for the ordering was an estimate of tokens.